An esports coaching platform wants its agent's match-review conversations analyzed with the team's own prompts, one model of its choosing per step, and custom handling of the findings. The developer tried the built-in memory cleanup and wants more say over the process.

That built-in option is Dreams, a research-preview feature of Claude Managed Agents. A dream accepts a memory store, 1 to 100 sessions, a supported model and optional `instructions`, and returns a reorganized output store.

For more control, the Claude Cookbook has a recipe called "Dreaming with a dynamic workflow" at https://platform.claude.com/cookbook/managed-agents-cma-dreaming-with-a-dynamic-workflow. It shows how to build your own dream with prompts and models you select. The developer also decides when it runs, which transcripts it reads, and what it does with them, which matches what the coaching platform wants to own.